**Q: I assumed I could post my PDF's contents straight to the session resources endpoint on the Claude API. Where do the bytes go in the body?**

They don't go in this request. The Claude API's beta Add Session Resource endpoint (`POST /v1/sessions/{session_id}/resources`) refers to a file by ID, so the file has to be uploaded before you can add it to a Managed Agents session. Once it's uploaded, pass its ID in `file_id`, a required body parameter that is a string between 1 and 128 characters long:

```json
{
  "file_id": "file_011CNha8iCJcU1wXNR6q4V8w",
  "type": "file"
}
```

The order is therefore upload first, then attach. An empty string isn't a valid `file_id`, since the minimum length is 1.